The `anthropic-workspace-id` header can carry one value on a base client and another on its copy in the Anthropic C# SDK. The base `AnthropicClient` gets `"wrkspc_..."` through `ClientOptions.ExtraHeaders`. `WithOptions` then derives a copy holding `"wrkspc_other"`, and `Messages.Create` called on the copy sends that second value to the Claude API.

```csharp
AnthropicClient client = new(new ClientOptions
{
    ExtraHeaders = new Dictionary<string, string> { ["anthropic-workspace-id"] = "wrkspc_..." },
});

var otherWorkspace = client.WithOptions(options => options with
{
    ExtraHeaders = new Dictionary<string, string> { ["anthropic-workspace-id"] = "wrkspc_other" },
});

var message = await otherWorkspace.Messages.Create(new MessageCreateParams
{
    Model = "claude-opus-5-6",
    MaxTokens = 1024,
    Messages = [new UserMessageParam { Content = "Hello" }],
});
```